Across much of sub-Saharan Africa, a facility's paper register is where health data is first recorded. From there it takes one of two paths: sometimes into the digital health system DHIS-2, and more often nowhere until staff copy the aggregate numbers into Excel manually, which is time consuming. Two sites in one region may use different formats, as may two countries. These are the conditions facing the International Rescue Committee, which has no control over data collection at most facilities it supports, since those are run by national ministries of health.